**Q: I gave one of Claude Tag's answers a thumbs-down in Slack, thinking it was just a rating. Now it has gone silent in that thread. Did I break something?**

Nothing is broken. Reacting 👎 to one of Claude Tag's replies mutes that thread, which surprises many people. Normally Claude Tag keeps replying without a mention in a thread it's already in, and the reaction stops that.

To bring it back, mention Claude in the thread with an actual request, for example:

```
@Claude please redo the summary using last week's numbers
```

A mention that carries a request is what brings Claude Tag back. The mute affects only that thread.